**Keeping a sandbox pod away from node credentials on EKS and GKE**

A pod running a Claude Managed Agents session should gain little or nothing from its node's cloud identity. Limiting the sandbox nodes' role or service account to image pulls and log writes reduces what is at stake. Blocking the path to the credentials depends on the platform. GKE clusters rely on Workload Identity or metadata concealment. EKS clusters require IMDSv2 only and an instance metadata hop limit of 1, a setting that holds even when a policy fails.